Darius, a freelance data scientist, has papers indexed and searchable. What his LangChain project in Python lacks is the language model, and he would also like to know what to change if demos feel slow.

The Claude Cookbook tutorial "Claude RAG agents with LangChain v1" (published March 14, 2024, `langchain-anthropic` 0.1.4) connects to Claude through the `ChatAnthropic` class. The connection requires a Claude API key, which is stored in a variable and passed in along with the model name:

```python
from langchain_anthropic import ChatAnthropic

ANTHROPIC_API_KEY = "<YOUR_ANTHROPIC_API_KEY>"

llm = ChatAnthropic(
    ANTHROPIC_API_KEY=ANTHROPIC_API_KEY,
    model_name="claude-opus-5-5",  # change "opus" -> "sonnet" for speed
)
```

The model selected is `claude-opus-5-5`. For Darius's second concern, the code comment suggests replacing "opus" with "sonnet" in the model name for speed. The resulting `llm` object is one of the three parts of the tutorial's XML agent, next to a prompt and a tools list.